**The option is missing in Cowork**

Amina, a project manager on Claude Enterprise, has Claude post updates to a Teams channel from Cowork. Her admin already set `teams_send_channel_message` to Always allow, yet she still can't choose to skip the confirmation there.

Cowork has an additional condition. For the Microsoft 365 connector tools that require confirmation (sending or forwarding email, sending Teams messages, creating, changing, deleting, or responding to calendar events, and setting an automatic reply), users in Cowork can choose Always allow only when the organization setting **Allow "Always allow" for connector tools** is on.

Amina needs her organization to turn that setting on, and she can then choose Always allow for the channel tool. From that point Claude may post without asking anyone first. Organizations that have enabled HIPAA keep the limit on these tools even when an admin sets Always allow.